How many requests did an organization send to Claude, and what did they cost? The request count comes from `GET /v1/organizations/analytics/usage`, which also reports token counts. The dollar figure, in USD, comes from `GET /v1/organizations/analytics/cost`. These endpoints belong to the Usage and Cost Analytics API, which is in beta. Whichever one is called, two headers go with each request: `anthropic-beta: analytics-usage-cost-2026-08-24` and `anthropic-version`.